Riders of a city bike-share app tap "ask about my trip" and expect a reply before the traffic light changes. The developer wants to know which Claude model to try first and how many seconds each one takes.

Anthropic gives comparative latency ratings, which rank models within the current lineup and are not measurements in seconds. Claude Haiku 5.5 is rated Fastest and Claude Sonnet 5.6 is rated Fast. Claude Opus 5.6, Claude Fable 5.2 and Claude Mythos 5.2, which is open only to verified organizations, are all rated Moderate.

For this screen, Claude Haiku 5.5 is the natural first candidate on speed. The actual wait also depends on prompt length, output length and thinking effort, so the developer should time real trip questions, and shorten prompts and answers if replies still lag.